**`situate_context(doc, chunk)` in the Claude Cookbook contextual retrieval guide**

`situate_context` is a Python function from "Enhancing RAG with Contextual Retrieval", a Claude Cookbook guide published September 13, 2024. It takes two strings: the full content of a document and the content of one chunk, meaning a smaller piece split from that document. The function asks Claude for a short situating context that places the chunk within the document, and it returns the Messages API response. The generated text is read from `response.content[0].text`.

```python
doc_content = jsonl_data[0]["golden_documents"][0]["content"]
chunk_content = jsonl_data[0]["golden_chunks"][0]["content"]
response = situate_context(doc_content, chunk_content)
print(f"Situated context: {response.content[0].text}")
```